After swapping the model name in a warehouse route planner from Opus 4.6 to a newer Opus, a developer sees every call to the Claude API fail with a 400. The request still caps how many tokens the model may spend reasoning before it answers.

That cap is `budget_tokens`, a field of the `thinking` parameter for extended thinking. It has been removed on Fable / Mythos 5/5.1/5.2, Opus 4.7+ and Sonnet 5+, and sending it to any of them returns a 400 error. On Opus 4.6 and Sonnet 4.6 it is deprecated, one step short of removal. The fix for all of these models is adaptive thinking, which carries no budget. In the Python SDK, the planner replaces its old setting with:

```python
thinking={"type": "adaptive"}
```